Catching a tool failure in Rust cannot rely on the automatic error wrapping that other Claude API SDKs provide. That wrapping, which returns a thrown error to Claude as a tool result with `is_error: true`, is part of the beta tool runner, and the Rust SDK ships without one. A Rust developer who needs to deal with tool errors writes the manual tool-use loop instead.